**`user_profile_not_found` (Claude API error)**

`user_profile_not_found` is a Claude API error code returned with HTTP status 400. It means that the request depends on a user profile, a platform's registration of an end customer, that does not exist in the organization or is no longer active. The request either names this profile by ID or names a resource that is bound to it, such as an External Key.

```
error_code: "user_profile_not_found"
details: UserProfileNotFoundErrorDetails
```